A new organization, or one with no protected health information (PHI) in any workspace? For a company that has or needs a Business Associate Agreement (BAA), those are the two possible homes for the Enterprise Frontier Safeguards (EFS) beta on Claude Platform. The new-organization route includes talking to the Anthropic account team before the terms are accepted. One factor picks the route: companies take the first if they have Legacy Zero Data Retention (ZDR) and the second if they don't.